**Example `prompts/list` response in MCP 2026-07-28**

A `prompts/list` response in version 2026-07-28 of the Model Context Protocol (MCP) specification returns the prompts that a server offers. This example lists one prompt, `code_review`, with a required `code` argument and an SVG icon. It also includes a pagination token in `nextCursor`, a cache hint of 600000 milliseconds in `ttlMs`, and a `"public"` cache scope.

```json
{
  "jsonrpc": "2.0",
  "id": "list-prompts-example",
  "result": {
    "resultType": "complete",
    "prompts": [
      {
        "name": "code_review",
        "title": "Request Code Review",
        "description": "Asks the LLM to analyze code quality and suggest improvements",
        "arguments": [
          {
            "name": "code",
            "description": "The code to review",
            "required": true
          }
        ],
        "icons": [
          {
            "src": "https://example.com/review-icon.svg",
            "mimeType": "image/svg+xml",
            "sizes": ["any"]
          }
        ]
      }
    ],
    "nextCursor": "next-page-cursor",
    "ttlMs": 600000,
    "cacheScope": "public"
  }
}
```